Ryu Yokoji, Co-Founder and CAIO of freee, gave a Code with Claude session about the company's product direction. He presented how freee is rebuilding its product from the ground up to become the SaaS (software as a service) that AI finds easiest to use. According to the session page on claude.com, the aim of this rebuild is back-office work that finishes itself, so that only the outcome reaches the customer.